**Q: I want users to click a participant's video to select them, but my window procedure never gets the click. This is the Zoom Meeting SDK on Windows with my own meeting window. What am I missing?**

The click goes to a window that the SDK owns. In Custom UI mode, the Zoom Meeting SDK for Windows draws video in a child HWND (window handle) inside your window, and that child has its own WndProc that intercepts input messages. Your parent window's WndProc therefore never sees mouse or keyboard events that land on the video area. The SDK forwards them through callbacks instead. As the Zoom plugin for Claude explains, clicks on the video must be handled in `onWindowMsgNotification`, not in your parent WndProc.